**Nightly job, 2,000 requests through Claude API batch processing. We only resend the failures. Does that cover requests Claude declined?**

No, because a declined request doesn't count as a failure there. In a batch, a request that Claude refused has the result type `succeeded`, so a resend step that looks only at errors skips it. What you'd see is a batch that reports no errors while some results hold no answer.

Add a pass over the succeeded results and read `stop_reason` on each one. A value of `refusal` means that Claude declined the request. Collect those requests into a list and send them again.